**Q: When a Claude Fable 5.2 call fails, our client retries on Claude Fable 5.1 with the same history. Will the thinking blocks make that retry blow up?**

The retry succeeds, but it loses reasoning. Claude Fable 5.1 can't read thinking blocks produced by Claude Fable 5.2. When a client-side retry, a router switch or a classifier refusal fallback moves a conversation from Claude Fable 5.2 to another model, the API drops whichever blocks that model can't read. You aren't billed for the dropped input tokens.

The drawback is that the receiving model, Claude Fable 5.1 in your case, works without that reasoning. This can raise cost and latency on the first turn after the switch.